Food trucks in one city share an ordering bot whose menu and rules add up to roughly 800 tokens. The developer is choosing among Sonnet and Haiku models and wants that repeated text billed at the lower reuse price.

With Claude prompt caching, the deciding number is each model's minimum cacheable prompt length. Claude Sonnet 5.6, Claude Sonnet 5.5 and Claude Haiku 5.5 cache prompts from 512 tokens, so the 800-token prompt qualifies on all three. Claude Sonnet 5 and Claude Sonnet 4.6 need 1,024 tokens, which leaves it slightly short. Claude Haiku 4.5 needs 4,096 tokens, far above what the bot sends.

Below the minimum, the Claude API processes the request without caching even when `cache_control` is set, and it returns no error. On Sonnet 5 or 4.6, expanding the menu text past 1,024 tokens can cost less overall, because cache reads cost much less than uncached input tokens.